**How big must a gap between two Claude effort levels be before I trust it? I ran each level once.**

Bigger than a task or two of pass rate, and bigger than cents of mean cost. On single runs, differences that small fall within noise and can't separate the settings. Say `low` and `high` are far apart, but `medium` and `high` differ by two tasks: the `medium`/`high` pair is undecided. The fix is repeat trials at just the settings in contention, with no need to redo the whole sweep. Those extra runs consume Claude API tokens, so estimate their cost and present it alongside the proposal. Keep the repeats byte-identical apart from `output_config.effort`, on the same model.